Squads reshuffle every quarter at a parcel-locker company, and each squad has its own workspace in the Claude Console organization. An engineer joining the routing squad is already in the organization but needs access to that squad's workspace, and the lead wants to see the resulting lineup.

With the Admin API in the Python SDK, `client.organization.workspaces.members.add` puts a user into a workspace with a workspace role, and `.list` shows each member's `user_id` and `workspace_role`. Both take the workspace ID first.

```python
client = anthropic.Anthropic()

member = client.organization.workspaces.members.add(
    "wrkspc_01JwQvzr7rXLA5AGx3HKfFUJ",
    user_id="user_01WxYzAbCdEfGhJkMnPqRsTu",
    workspace_role="workspace_developer",
)

for m in client.organization.workspaces.members.list(
    "wrkspc_01JwQvzr7rXLA5AGx3HKfFUJ", limit=10
):
    print(f"{m.user_id}: {m.workspace_role}")
```

Adding a member in a Claude Console organization sends an access token from `ANTHROPIC_AUTH_TOKEN`. Unset `ANTHROPIC_API_KEY` beforehand, because the SDK sends the key when both exist. Claude Enterprise organizations use the User management samples.